The organization default model in Claude Code (Claude Enterprise plans, v2.1.196 or later) is checked against restrictions before it is adopted. With default prefix matching and `enforceAvailableModels` set, a default outside the `availableModels` allowlist is remapped to a listed model, if the member can use one. A default that the organization restricts, or that is unavailable for the account, is skipped. Default can then use another role default or the organization-wide default, and otherwise resolves as if none were set.